Two colleagues ask a learning coordinator whether a Claude Academy course suits them. One is a junior developer whose company has never tried Claude Code. The other heads platform engineering at a firm where developers use Claude Code daily but every sign-off and handoff still waits on someone's calendar.

The course in question, "The AI-native SDLC playbook", fits the second person. It covers the software development lifecycle (SDLC) and is for engineering, platform, and security leads whose organization already uses Claude Code and whose approval gates, reviews, and handoffs still run at human speed. The junior developer matches neither the role nor the condition that Claude Code is already in use. The platform head matches both and can finish the 14 lessons in 1.5 hours.